**Q: What does "Edit the avatar, don't regenerate it" mean in the QuickDesign skill?**

It is the title of a reference rule in the QuickDesign skill, which belongs to the quickdesign plugin in the GitHub repository anthropics/claude-plugins-community. The rule applies when a user supplies an avatar, meaning a selfie, lifestyle photo or portrait, and the setting doesn't change. In that case it tells Claude to write a prompt that has the image-edit model modify the uploaded photo rather than compose a fresh frame. In practice the prompt opens with something like "Edit @Image1 to add...", where `@Image1` is the label for the avatar photo, and avoids openings like "Compose a single photo-realistic frame...". The stated aim is to keep the photo's authenticity.